During release prep, Yuki asks Claude in Slack to draft a changelog from recent commits. Claude stops with "I hit an authentication error and couldn't finish this turn," and she's tempted to retype everything in a new conversation.

With Claude Tag, the first move is to stay in that thread. Claude kept the work done so far, and the cause is usually temporary. The steps are:

1. After a few minutes, Yuki, as the requester, mentions Claude in the same thread. The session picks up where it stopped.
2. If the message repeats on every retry, check the channel's GitHub repository access (the repository's grant to the channel and the GitHub App installation's coverage), then start a new thread.
3. If access checks out and the message still recurs, contact Anthropic support at support.claude.com with the channel and the time it happened.